**Which `product_surface` value marks a Claude in Chrome session in the Compliance API, and can any organization fetch those?**

The value is `claude_in_chrome`, and access was released for Claude Enterprise organizations. On September 18, 2026, the Compliance API's local session endpoints began to also return transcripts of Claude in Chrome sessions, in beta for those organizations. You authenticate with your existing Compliance Access Key, and it needs the `read:compliance_user_data` scope. If your code branches on `product_surface` when it reads from the local session endpoints, add a case for `claude_in_chrome` so these transcripts are handled.